To see which shell command Claude ran in the code execution sandbox on the Claude API, read `input.command` of the `server_tool_use` block whose `name` is `bash_code_execution`. Its `id` looks like `srvtoolu_...`. The command's `stdout`, `stderr`, `return_code`, and `content` list come afterward, in an object of type `bash_code_execution_result`. That object is the `content` of a `bash_code_execution_tool_result` block, whose `tool_use_id` equals the call's `id`. This Python SDK loop reads the results from a Messages `response`:

```python
for item in response.content:
    if item.type == "bash_code_execution_tool_result":
        if item.content.type == "bash_code_execution_result":
            print(item.content.stdout, item.content.return_code)
```